In the `ant` CLI for the Claude API, `--help` answers at two levels. Placed directly after `ant`, it prints the full list of API resources that the tool exposes. Appended to any subcommand, it shows the flags and parameters of that subcommand. The resource list is local, and the same resources are documented in the Claude API reference.

```bash
ant --help
ant messages create --help
```